Three weeks before finals, a third-year student wants a plain picture of where her memorization stands and which rules keep slipping away. The flashcards skill in the law-student plugin of Anthropic's claude-for-legal repository gives a progress snapshot with its `--stats` flag:

```
/law-student:flashcards Evidence --stats
```

Per subject, it reports total cards, the distribution across buckets (the stages new, learning, review and mastered), cards due today and cards reviewed this week. It also highlights any card that has bounced down to `new` more than twice. The skill treats those as stuck concepts and marks them as worth drilling verbally with `/law-student:socratic-drill`, the plugin's skill for Socratic questioning.